**The Relativity plugin's tool set**

The Relativity plugin for Claude, which works with RelativityOne, lists 24 tools on its Claude marketplace page. Every one of those tool names begins with the prefix `relone_`. The list opens with `relone_connection_status` and closes with `relone_list_object_types`, and the names in between refer to clients, matters, users, groups, workspaces, workspace templates and workspace creation jobs.

```
relone_connection_status
relone_list_object_types
```